**Troubleshooting: a Claude Managed Agents session stopped with `budget_reached`**

*Symptom.* A session created with a `budget` (an enforced cap on its token cost at public list prices) goes idle, and the stop reason is `budget_reached`.

*What it means.* The session is paused. Files, tool state and conversation are still there, and nothing has to be rerun.

*Check the numbers.* The code uses the Python SDK (`anthropic>=0.121.0`) and the Managed Agents beta header. `session` is the object that `sessions.create` returned.

```python
import anthropic

client = anthropic.Anthropic()
BETAS = ["managed-agents-2026-04-01"]

paused = client.beta.sessions.retrieve(session.id, betas=BETAS)
print(paused.status)                       # idle
print(paused.usage.list_cost.amount)       # cents, as a string
print(paused.budget.max_list_cost.amount)  # cents, as a string
print(paused.usage.input_tokens, paused.usage.output_tokens)
print(paused.usage.active_seconds)
```

Spend slightly above the cap is normal. The cap is enforced between model requests, so the request that crosses it finishes first. The Claude Cookbook's research agent, whose model defaults to `claude-sonnet-5-5`, paused at $0.12 against a $0.10 cap.

*Check the progress.* The event log records what the agent did before the pause.

```python
events = list(client.beta.sessions.events.list(session.id, limit=1000, betas=BETAS))
tool_calls = [ev for ev in events if ev.type == "agent.tool_use"]
messages = [ev for ev in events if ev.type == "agent.message"]
```

An empty `messages` list does not indicate a fault. An agent still gathering sources may have said nothing when the cap fired, and the cookbook run had 11 tool calls with no message.

*Fix.* Call `client.beta.sessions.update` with a `max_list_cost` higher than the consumed cost. That lifts the pause, and the session continues the interrupted turn from the state where it stopped, with its context preserved.